Stopping a running MCP (Model Context Protocol) task is done by pointing at the JSON-RPC request ID of the request that the task wraps. The message is the `notifications/cancelled` notification, according to SEP-1686, the 2025-10-20 proposal preserved as history of the `2025-11-25` specification's experimental tasks feature. The party executing the task is expected to set the status to `cancelled` right away and stop working. The stop is best-effort and can lag, since notifications are asynchronous. A task already in a terminal status (`completed`, `failed`, `cancelled` or `unknown`) should be left alone, with the notification ignored.